An administrator at a game studio has registered a separate trace collector with the Claude API for each team that asked. Ten are now registered, and four of them are switched off because those projects shipped. A new team wants its own, and he assumes the four idle ones leave him plenty of room.

They don't. Each registration is a telemetry destination, the Claude API's record of an OpenTelemetry endpoint that receives an organization's spans. An organization can have at most 10 telemetry destinations, and disabled ones are included in that count. With six enabled and four disabled, the studio is already at the limit.

He should also plan for how a new destination begins. One created with `POST /v1/organizations/telemetry_destinations` starts in state `enabled`, so no separate step is needed to turn it on.